A field-inspection app lets technicians attach a voice memo and a PDF checklist to each report. The backend, written with an official OpenAI SDK, sends the memo as an `input_audio` content part and the checklist as a `file` content part. Pointed at the Claude API for a trial, these requests return a 400 error.

Claude's OpenAI SDK compatibility layer, which lets that SDK call Claude, does not support audio or file inputs. A request containing either an `input_audio` or a `file` content part is rejected. This differs from most unsupported fields, which the layer ignores without an error.

For the trial, the developer has to remove both kinds of content part and send the technicians' notes as text. For the PDF checklists, the native Claude API is the fit, since PDF processing is part of its full feature set.